**Timeline: the seconds between a delete request and a deleted session**

A user of a research app built on Claude Managed Agents clicks to remove a session whose turn has just finished. Here is the order in which a careful TypeScript client acts.

*The idle arrives.* The server-sent events stream delivers `session.status_idle` with `end_turn`, meaning normal completion. The session's queryable status can trail that event slightly, so the client does not delete yet.

*Workflow runs are settled.* The session has one workflow run still open. An `idle` status does not cover this case: a delete or archive might return a 400 anyway, and an archive that succeeds would end the run. The client has two options, asking the agent to stop its runs or waiting until each run has ended. This app waits.

*The status is polled.* The client retrieves the session at most 10 times with 200 ms between attempts and stops at the first status other than `running`:

```ts
async function settled(id: string) {
  for (let i = 0; i < 10; i++) {
    const s = await client.beta.sessions.retrieve(id)
    if (s.status !== 'running') return true
    await new Promise(r => setTimeout(r, 200))
  }
  return false
}
```

*The call is made, or withheld.* With no run open and `settled()` returning `true`, both conditions hold, and the client calls `sessions.delete()`. An archive feature would call `client.beta.sessions.archive(session.id)` at this same point. If `settled()` returns `false`, the session was still running after about 2 seconds. The client then makes no call and either lets the session settle or escalates.